**Getting rid of or changing a saved environment in Claude Desktop**

How you remove a saved environment from the Code tab of Claude Desktop depends on its type. Cloud ones are archived, while local and SSH ones are deleted. To delete or change one, find it in the environment selector, hover over it and click the gear icon. The deletion control is **Delete environment**, found in **Edit environment**. If you only want a new Claude Code session in that environment, select the entry itself.